The Zoom plugin's "Minutes Calculation for Billing" guide, in the anthropics/knowledge-work-plugins repository, names three skills as needed for calculating Zoom SDK usage. The first, `zoom-rest-api`, is listed for the Reports API. The second, `webhooks`, is listed for real-time tracking. The third, `zoom-video-sdk`, is listed for the Session Quality API. Each skill is paired with one of these three jobs under the guide's "Skills Needed" heading.